Usage data is the place to verify prompt cache hits on the Claude API. It reports what happened on the calls that were made, and a code review shows only what the code was meant to do. After adding or moving `cache_control` markers, confirm from usage that cache reads are occurring before treating caching as working.